**Renamed a Claude Code background session. Will the name still work after its process gets restarted?**

Yes. Claude Code keeps a name you set with the `/rename` command or with `Ctrl+R` when the supervisor, the process that hosts background sessions, stops and restarts the session's process. You can still reach the session by that name from your shell:

```bash
claude --resume <name>
```

Replace `<name>` with the name you gave it. Background sessions are the conversations that keep running without a terminal attached and show up in agent view (`claude agents`). Agent view is in research preview, so its keyboard shortcuts may change.